Amir runs infrastructure for a game studio. He wants his Claude Code plugin to step in before an action happens, sometimes permitting it, sometimes refusing it and sometimes correcting one of its values.

A PreToolUse hook does this. According to the plugin-dev hook-development skill, it executes before any tool runs and is used to approve, deny or modify tool calls. Its output has this shape:

```json
{
  "hookSpecificOutput": {
    "permissionDecision": "allow|deny|ask",
    "updatedInput": {"field": "modified_value"}
  },
  "systemMessage": "Explanation for Claude"
}
```

Inside `hookSpecificOutput`, `permissionDecision` takes one of "allow", "deny" or "ask", and `updatedInput` carries the modified fields, which is where Amir puts a corrected value. The `systemMessage` field sits outside that object and holds an explanation for Claude.